Resumption tokens issued through Claude Models on Google Cloud (Google managed) are scoped to a Google Cloud project. A resumption token is what Resumable Messages, a beta feature enabled with the header `resumption-2026-10-08`, can return so that a later request can continue a stopped turn. The general rule says that only the organization and workspace that received a token can use it. On this platform the project fills both of those roles, so the request that resumes the turn has to come from the same project that was handed the token.